Tomás has just become head of marketing at a company that sells accounting software. The chief executive gave him one priority: when buyers put questions to AI tools, the company should come out ahead of its rivals. Tomás needs to know whether any vendor addresses people in his role and what approach it takes.

AirOps, whose AI Marketing Platform is listed in the Claude Marketplace, describes its audience as marketing leaders. AirOps says it helps them "win AI search through strategy, content systems, and multichannel execution." That claim has three parts that Tomás can compare with his own plan: a strategy, systems for content, and execution across more than one channel. AirOps adds that its platform and agents are powered by Claude and supported by its team of experts.